# Field by field: the object returned when you cancel a Message Batch

A Message Batch is a group of Messages requests that the Claude Message Batches API processes asynchronously. To stop one that is currently processing, the Python SDK passes its ID to the cancel endpoint:

```python
import anthropic

client = anthropic.Anthropic()
message_batch = client.messages.batches.cancel("msgbatch_01HkcTjaV5uDC8jWR4ZsDV8d")
print(message_batch)
```

A sample response, taken from a batch with a different ID, looks like this:

```json
{
  "id": "msgbatch_013Zva2CMHLNnXjNJJKqJ2EF",
  "type": "message_batch",
  "processing_status": "canceling",
  "request_counts": {
    "processing": 2,
    "succeeded": 0,
    "errored": 0,
    "canceled": 0,
    "expired": 0
  },
  "ended_at": null,
  "created_at": "2024-09-24T18:37:24.100435Z",
  "expires_at": "2024-09-25T18:37:24.100435Z",
  "cancel_initiated_at": "2024-09-24T18:39:03.114875Z",
  "results_url": null
}
```

**`id` and `type`** name the batch and mark the object as a `message_batch`.

**`processing_status`** reads `canceling`. The call starts the cancellation, and finalizing it comes later.

**`request_counts`** still places both requests under `processing`. The `canceled` counter sits at 0 along with `succeeded`, `errored` and `expired`, so at this moment nothing has been counted as canceled.

**`created_at`, `expires_at` and `cancel_initiated_at`** all carry timestamps. The last of the three is the one tied to the cancel call.

**`ended_at` and `results_url`** are both `null`. The batch has not ended in this snapshot, and no download location is given.

The status later changes from `canceling` to `ended`, which is also where a batch that runs to completion finishes. A loop that calls `client.messages.batches.retrieve` until `processing_status == "ended"` therefore tells you when the cancellation is final. The ended batch might contain partial results, covering requests that were processed before the cancellation.